**Q: My models always end up with a circular reference around interest. How does the 3-statement-model skill in anthropics/financial-services set up debt, and does it say anything about that?**

It does. The debt schedule in the skill's formula reference, part of Anthropic's model-builder agent plugin, rolls the balance forward and calculates interest on the average balance:

```
Beginning Debt Balance
+ New Borrowings
- Repayments
= Ending Debt Balance

Interest Expense = Avg Debt Balance × Interest Rate
```

Ending debt is beginning debt plus new borrowings minus repayments. A note under the interest formula offers two ways to deal with circularity. You can apply the interest rate to the beginning balance, which avoids the circular reference, or you can iterate if circular references are enabled.